**Can a tool's name differ from its Java class name?**

Suppose a project's convention calls for a class named `WeatherToolImpl`, while the tool should be known to the Claude API as `get_weather`. Left alone, the Anthropic Java SDK would convert the simple class name to snake case and produce `weather_tool_impl`. Renaming the class is unnecessary: the annotation `@JsonTypeName` replaces the derived name with the string it holds, unchanged.

```java
@JsonTypeName("get_weather")
static class WeatherToolImpl {
    public String location;
}
```

The class is then added as usual, with `.addTool(WeatherToolImpl.class)` on the builder of the beta `MessageCreateParams` class.